**Anthropic PHP SDK 0.12.0**

Version 0.12.0 of the Anthropic PHP SDK (`anthropic-sdk-php`) was released on 2026-04-08. Its one listed feature was API support for Claude Managed Agents. Later releases built on that support. Version 0.20.0 (2026-05-06) added Managed Agents multiagents and outcomes, webhooks and vault validation, and version 0.29.0 (2026-06-09) added Managed Agents deployments and environment variable credentials.